**Clearing out old work but keeping the spreadsheets**

Jonas, a construction estimator, wants to tidy away a finished bid but still needs the spreadsheets that Claude built for it.

His organization deploys Claude Desktop with its own model provider and has turned on the project coordinator, so his Cowork project has threads. He should delete the thread from its menu in the project. The files that Claude made in it then stay with the project, in a folder named after the thread.

A file that is already there with the same content isn't added twice. Any other file with a taken name gets a number, such as `costs 2.xlsx`. If the project can't keep the files, for example because one can't be read, the app asks Jonas again before it deletes them with the thread. Deleting from elsewhere, such as **Recents**, deletes the files that Claude saved outside his folders.